# Decision guide: which Claude Code option fits the situation

**Login stalls because the browser callback can't reach localhost.** This happens in WSL2, over SSH and in containers. On Claude Code 2.1.126 or later, run `claude auth login` and paste the OAuth code into the terminal.

**The `/model` picker doesn't show a gateway's models.** Confirm that `ANTHROPIC_BASE_URL` points at an Anthropic-compatible gateway, then check the version. In 2.1.126–2.1.128 the picker reads the gateway's `/v1/models` endpoint automatically. From 2.1.129, set `CLAUDE_CODE_ENABLE_GATEWAY_MODEL_DISCOVERY=1`.

**One MCP server's tools must always be available.** Set `alwaysLoad` to `true` in that server's config, an option from 2.1.121 that exempts all its tools from tool-search deferral. If the server hits a transient error at startup, that release also retries it automatically up to 3 times rather than leaving it disconnected.

**Permission prompts should be skipped.** Weigh what `--dangerously-skip-permissions` covers first. Since 2.1.121 it doesn't prompt for writes to `.claude/skills/`, `.claude/agents/` or `.claude/commands/`. Since 2.1.126 it also lets through writes to `.claude/`, `.git/`, `.vscode/`, shell config files and other paths that were previously protected. Catastrophic removal commands continue to prompt as a safety net.

**A project's Claude Code state should be deleted.** Use `claude project purge [path]`, added in 2.1.126. Transcripts, tasks, file history and the config entry all go. The supported flags are `--dry-run`, `-y/--yes`, `-i/--interactive` and `--all`.